A taxonomic tree is the structure behind cascading ticket routing with Claude. Intents are organized into broad categories with narrower ones beneath them, and a series of classifiers is created at every level of the tree. This design is an alternative to one large classification prompt for cases with 20+ intent categories, where the examples needed keep expanding and the prompt can become unwieldy. The result is a hierarchical system that uses a mixture of classifiers.